**When Windows refuses the `installedUpdateEnforcementEnabled` switch**

`installedUpdateEnforcementEnabled` turns on an automatic restart that moves Claude Desktop to the newest installed version in third-party (3P) deployments with `disableAutoUpdates` set. For `.msix` installs, Windows can refuse that switch. Claude Desktop then comes back on the version it had and shows **Relaunch to update** in the sidebar again. It doesn't try the switch again by itself until it next starts, such as after someone quits and reopens it, or until a newer version is installed.